A checkpoint block for Opus executors is available from Anthropic as short system prompt text for the advisor tool (beta, header `advisor-tool-2026-03-01`). The executor is the model carrying out the task, and the block gets it to consult the stronger advisor model more often. It is a remedy for under-calling on a specific workload. Anthropic says not to add it as a default: add it only after observing the Opus executor skip the advisor on tasks where a consult would have helped.